**`expires_in_seconds`, `expires_at`, `page`, `next_page`, and `ids[]`**

`expires_in_seconds` is set when uploading a file through the Files API, and the resulting file objects report `expires_at`. For listing files, `page` and `next_page` handle pagination, while `ids[]` acts as a filter. These belong to the current response format, which the Claude API began using on August 19, 2026, for requests sent without the `files-api-2025-04-14` beta header. A `/v1/files` request that included the header got the previous format.